Marco runs support for a bike shop. To find past tickets that resemble a new one he matches keywords, which pulls in unrelated messages. The Claude Cookbook guide "Classification with Claude" searches by meaning instead, with the Python method `VectorDB.search(query, k=5, similarity_threshold=0.75)`. It embeds the query with VoyageAI's `voyage-2` model, then scores and ranks the stored training embeddings:

```python
similarities = np.dot(self.embeddings, query_embedding)
top_indices = np.argsort(similarities)[::-1]
top_examples = []
for idx in top_indices:
    if similarities[idx] >= similarity_threshold:
        example = {
            "metadata": self.metadata[idx],
            "similarity": similarities[idx],
        }
        top_examples.append(example)
        if len(top_examples) >= k:
            break
```

Scores run from highest to lowest. Marco gets up to `k` matches to show Claude as examples, and fewer when not enough reach the threshold. Each match is a dict with `metadata` and `similarity`. Searching with no data loaded raises a `ValueError`.